**Spotted a stop reason in our logs I'd never seen: `schema_enforcement_failed`. What is my app supposed to do with that response?**

Drop it. The Claude API sets `stop_reason`, the field explaining why generation ended, to `"schema_enforcement_failed"` when the output never matched the schema you supplied. Two rules follow: discard the output, and execute no tools from that response.

In Python, put the check ahead of any code that parses content or dispatches tool calls:

```python
if response.stop_reason == "schema_enforcement_failed":
    raise RuntimeError("Output did not match the schema; response discarded")
```

Compare this with `"tool_use"`, the value under which Claude wants a tool called and your application runs it and continues.